`null` has limited use in the Claude API's beta Update a Telemetry Destination request, which edits an organization's OpenTelemetry export target. Only these accept it: `display_name`, `traces`, `traces.endpoint_url`, `traces.content_mode`, `traces.max_content_bytes`, and individual values inside the `headers` map. The `headers`, `state` and `workspaces` fields themselves can't be `null`.